Lena leaves Claude Code running on a home computer with unreliable Wi-Fi and follows the session from her phone. She used to lose the link after short outages, and once lost it by reopening the same conversation in a second terminal.

Remote Control, the feature that connects a Claude Code session to other devices, changed on both points in Claude Code 2.1.232 (August 13, 2026). It began reconnecting for about 30 minutes after a network blip, and it stopped dropping after a few blips spread across an hour. Resuming a conversation also stopped silently taking Remote Control away from another Claude Code on the same machine that still has it. Moving it became an explicit step, which the release note gave as "run `/remote-control` there to move it".